**Q: I'm new to this. While paying for Claude I got a text with a code from my bank, ignored it, and then the payment didn't go through. Was I supposed to do something with it?**

That code was probably part of 3D Secure (3DS) verification, an authentication step that applies to some card transactions. If your Claude payment requires 3DS, you need to complete the authentication successfully, and leaving it unfinished is a common factor in declines. The step may involve entering a one-time password sent to your registered mobile device, or confirming the transaction through your bank's app or website. Try the payment again and finish whichever verification your bank asks for.